Asking Claude in Chat to look through your earlier conversations won't work once your organization has moved from Claude Enterprise to a third-party inference provider. Chat in that setup has neither chat-history search nor nightly summaries. Memory does remain a feature, and it's kept on your own computer. These are the memory and search behaviors of Claude Desktop on 3P.